**The working folder for a legal research memo**

A working folder is the local folder that Claude reads from and writes back to during a Claude Cowork task. For a legal research memo, put the research request, the relevant facts and a prior memo in house format into one folder on your machine. Then click **+ Add folder** in the Claude desktop app and select it. Because the facts are in the folder, the memo applies the law to your situation and does not just restate it in the abstract.